`files[]` is the name that every file part must carry when a Plugin version is uploaded through Create Plugin Version in the Claude Plugins API (Claude Enterprise organizations only). The brackets matter, since a part named plain `files` is not read. In cURL the pattern looks like this, with `filename` giving the file's path within the Plugin:

```bash
-F 'files[]=@SKILL.md;filename=skills/review-pr/SKILL.md'
```